Ines edits a travel magazine, and her team spent years on its style guide. She is happy for an agent to consult the guide while drafting itineraries, but she does not want the agent altering a word of it.

Anthropic's launch-your-agent skill maps the concern "Don't let it rewrite our reference docs" to one Claude Managed Agents mechanism: a memory store attached `read_only`. A memory store holds knowledge that persists across runs, and the `read_only` attachment lets the agent consult that material without changing it.

Question 6 of the skill's founder interview, on boundaries, also has a mapping for a different concern. When a founder raises compliance or data residency, the mechanism is a self-hosted sandbox environment on the founder's own infrastructure.

At this question both are treated as hardening, so each is written into Next directions, the plan for later versions, for the founder to apply after the session.